Half a year into a construction dispute, an associate general counsel realizes that discovery has surfaced a new topic and a project-tracking system nobody listed when employees were first told to keep records.

The `--refresh` mode of the `/legal-hold` skill, in Anthropic's claude-for-legal litigation-legal plugin, handles this periodic reaffirmation. It drafts a refresh notice when the matter's `next_refresh` date in `_log.yaml` is earlier than today, or when the user invokes it manually, so she need not wait for the date. The cadence defaults to 6 months and is adjustable per matter.

The skill asks for three inputs: scope changes since the last refresh (new topics surfaced in discovery, new custodians, new systems), custodians to add or remove, and re-confirmation language. It does not refresh on its own. She reviews the scope changes before the notice goes out.